The Claude Haiku 5.5 migration guide is written for developers who are adopting Claude Haiku 5.5 after building on previous Claude versions. It is one of four migration guides for the latest models in Anthropic's Claude Platform documentation, and Claude Haiku 5.5 is the only model in its title. The remaining three address Claude Opus 5.6, Claude Sonnet 5.6, and the pair Claude Fable 5.2 and Claude Mythos 5.2. Support can be contacted about any issues that come up during the migration.